# Glossary of numbers in a first Claude API project

Several numbers appear in the starter programs for the Anthropic SDKs, and each one controls something different.

**25** is the Java version. Both build files in the Claude API Java quickstart target it. Gradle declares a toolchain:

```kotlin
java {
    toolchain {
        languageVersion = JavaLanguageVersion.of(25)
    }
}
```

Maven sets the property `maven.compiler.release` to 25, next to `project.build.sourceEncoding`, whose value is `UTF-8`.

**3.27.0** is the Anthropic Java SDK version that the quickstart shows. In Gradle, with `mavenCentral()` as the repository, the line is `implementation("com.anthropic:anthropic-java:3.27.0")`. In Maven the same three parts fill a `<dependency>`: `com.anthropic` as groupId, `anthropic-java` as artifactId and `3.27.0` as version. Maven Central is the place to find the current version.

**v2** ends the Go SDK's import path, `github.com/anthropics/anthropic-sdk-go/v2`. Go code refers to the package as `anthropic`, as in `anthropic.NewClient()`. The Go starter program is a module created with `go mod init claude-quickstart`, and it also imports `context`, `fmt` and `log`.

**5-6** ends the model ID `claude-opus-5-6`. Python and TypeScript programs pass the ID as the string `"claude-opus-5-6"`. The C# and Go starters use SDK constants spelled with an underscore: `Model.ClaudeOpus5_6` in C# and `anthropic.ModelClaudeOpus5_6` in Go.

**1000** is the max-tokens value in the first request. Python and TypeScript call the field `max_tokens`, while C# and Go call it `MaxTokens`. It is one of three things that the first request passes, the other two being the model and a messages list that holds a single user message.